**How do I get the Ruby version of Claude's "Build an async tool loop" tutorial, and is it more complete than the Python sample?**

Append `?sdk_languages=ruby` to the tutorial's URL. The other accepted names are `typescript`, `csharp`, `go`, `java`, `php` and `rust`. With Python, that makes eight languages: Python, TypeScript, C#, Go, Java, PHP, Ruby and Rust. The program comes in five parts, which you put in one file in order.

It is no more complete. It omits the same things as the sample Python loop for async tools on the Messages API: progress updates, later user messages, failed requests beyond the SDK's retries, the cases for server tools, the MCP connector and programmatic tool calling, and the `thinking` and `fallbacks` parameters.